Connectors (remote MCP servers) added from the connector directory in claude.ai carry details of their listing when the Claude API returns them from `GET /v1/organizations/connectors`, while custom connectors have null in that place. In the example response the listing has `id`, `description`, `directory_url`, `name` and `url`, and both the field and its `type` are named `directory_connector`:

```json
{
  "id": "id",
  "description": "description",
  "directory_url": "directory_url",
  "name": "name",
  "type": "directory_connector",
  "url": "url"
}
```

List Connectors is a beta endpoint limited to Claude Enterprise organizations, excluding Claude Console organizations and any with HIPAA readiness enabled.